**Q: Can I get a copy of the voice clips I let Anthropic keep from my Claude conversations?**

Yes. Export your Claude data, and the download includes any voice recordings you've shared with Anthropic.

Only shared audio is there to export. By default, Claude converts voice mode and dictation speech to text and deletes the recording, so Anthropic keeps audio only when you opt in and share it, which is currently possible in Claude for iOS and Android on Free, Pro, Max, and Ultra plans. Shared recordings are kept for 30 days and are then deleted from Anthropic's systems.